Analysts chat for hours with a spreadsheet assistant built on Claude Fable 5.1. Most turns are small formula fixes, but now and then someone asks for a full revenue forecast. The developer pins one reasoning depth for the whole session, afraid that changing it would mean paying again to store the long history.

Per-message effort removes that trade-off. The `effort` parameter steers how much Claude Fable 5.1 thinks, and defaults to `high` on the Claude API. With per-message effort, the level can change partway through a conversation without invalidating the prompt cache, which holds earlier content for cheaper reuse.

The assistant can pick one level for formula fixes and another when the forecast arrives. Keeping the cache valid matters on Claude Fable 5.1, where a cache read costs $0.25 per million tokens and a 5-minute cache write costs $12.50.